**How do I let an enum field come back as null?**

*Status is "open" or "closed", but sometimes the input doesn't say. `nullable: true` errors out.*

`nullable` belongs to OpenAPI, not JSON Schema, and Claude structured outputs return a 400 error for it. A plain field takes a type list instead, such as `"type": ["string", "null"]`. A schema with `enum`, `const`, or `allOf` needs a different form: make it one branch of an `anyOf`, with `{"type": "null"}` as the other.

```json
{
  "anyOf": [
    { "type": "string", "enum": ["open", "closed"] },
    { "type": "null" }
  ]
}
```

On Claude 5.5 and earlier models, properties that allow `null` count toward a limit on union types.